After acquiring a competitor, a furniture retailer has employees with two kinds of email address. The original staff log in to work apps through Okta, while the acquired team still uses Google Workspace. Marcus, Primary Owner of the Claude Enterprise plan, wants both groups on company logins within one Claude organization.

Two domains are fine. For single sign-on (SSO), offered on Team plans, Enterprise plans and Console organizations, a single organization can verify multiple domains. The obstacle is the two Identity Providers (IdPs), the services that handle employee logins. All verified domains must be managed through one IdP, and verifying domains from separate IdPs within the same organization is not supported.

For Marcus to verify both domains in this organization, the retailer first needs both managed by the same IdP.